`cma-agent-identity` is the Kubernetes secret that carries the agent identity signing key to a self-hosted Claude Managed Agents server. Agent identity is the feature in which the server signs short-lived tokens that name an agent. Create the secret in the `cma-server` namespace from the key file:

```bash
kubectl -n cma-server create secret generic cma-agent-identity --from-file=agent-identity/signing-key.pem
```

Afterward, open the server chart's values file and set `server.agentIdentity.secretName` to `cma-agent-identity`.